**Auto mode's server-side check and project settings**

Auto mode in Claude Code has a server-side check that can be switched on or off. Claude Code 2.1.319 (November 6, 2026) changed who can override a user's choice about it. Once the user has switched the check off outside the project, neither the project's settings files nor a plugin can switch it back on. The off choice made outside the project holds.